Out of curiosity about how much work a refactor takes, Aaliyah has been scrolling back through Claude Code transcripts and counting tool uses by hand. She would rather have code do it at the moment each one happens.

The `tool.call` event in a Claude Code mod fits. A mod is a plugin whose JavaScript or TypeScript functions, called hooks, run on events; it requires Claude Code v2.1.287 or later. A `tool.call` hook runs each time Claude is about to use a tool, so a counter there goes up once per call:

```javascript
let calls = 0

export function register(on) {
  on('tool.call', async ($, e, next) => {
    calls += 1
    return next(e)
  })
}
```

The argument `e` carries the event's input as plain data, such as the tool call's name and arguments. Returning `next(e)` passes the event on, so the tool runs as usual.